A personal injury lawyer worries that an AI tool will put a client's surgery before the scan that led to it, or drift from what the records say. Eve Legal, an AI-native platform for plaintiff firms, pays attention to both risks when choosing models. Anthropic's case study explains that injury cases hinge on timelines, so a model has to reason precisely about when treatments happened and in what order. Matt Noe, Eve's Co-founder and Chief Product Officer, named this skill, temporal reasoning, as Claude's standout. On accuracy across enormous records he said, "Faithfulness and grounding on long documents is another dimension where we measure models, and Claude always stands at the top." These are Noe's assessments, given when Claude Opus 4.8 was Eve's production default for its most complex work.